A marketing-copy assistant built on Claude has a mix of large agencies and small studios as customers. While adding enterprise safeguards, the developer finds that several studios don't qualify, and she drafts a change that would lock their accounts.

Locking them out isn't necessary. The assistant is classified as a promptable offering, so it can serve only eligible end customers with Enterprise Frontier Safeguards (EFS). End customers are the company's own customers, here the agencies and studios. That limit governs who gets EFS. A promptable offering's other end customers can still be served with standard data retention and human review.

She can keep both groups on the product. End customers who are eligible when first served can receive EFS. The studios that aren't eligible continue to use the assistant under standard data retention and human review.